Seventeen tools appear on one Claude Marketplace listing for organising, extracting, drafting and verifying the facts of a matter. Five names begin with `get_`: `get_audit_trail`, `get_document_index`, `get_draft_templates`, `get_matter_summary` and `get_workspace`. Three prefixes have two tools each: `search_matters` and `search_workspaces`, `render_search_results` and `render_workspace`, and `assistant_reply_to_elicitation` and `assistant_wait_for_run`. The remaining six are `analyze_bank_statements`, `ask_fact_explorer`, `create_chronology`, `draft_document`, `export_workspace` and `query_workspace`. All 17 belong to Mary, a plugin for Claude.